A user who wants a policy gap drafted away in Anthropic's regulatory-legal plugin can paste a diff summary from `/regulatory-legal:policy-diff`, or describe the gap in a message, in which case Claude is told to capture three things: the requirement, the regulation and the affected policy. The user can also give a `GAP-ID`, whose entry comes from this file or its matter-level equivalent:

```
~/.claude/plugins/config/claude-for-legal/regulatory-legal/gap-tracker.yaml
```

These are the three gap inputs that `/policy-redraft` in anthropics/claude-for-legal accepts.